**Q: One of our engineers wants to use Claude Code from Slack and from her phone. We have a Claude Console org. Where's the toggle?**

Claude Console has no such toggle, because those surfaces aren't available there. Claude Code on the web, Claude Code on mobile, Claude Code in Slack (called Claude Tag) and Code Review are all additional product surfaces that an organization gains by moving from Console to Claude Enterprise. Custom data retention controls come with Enterprise as well.

If purchasing is the obstacle, note that Claude Enterprise is available via AWS Marketplace. A company that already buys through that channel can run procurement there.